# Worked Example: One Developer's Place in the MCP Hierarchy

Consider a developer named Priya who wants to help with one of the Model Context Protocol (MCP) SDKs. Her situation is traced here through the rules of SEP-932, the Specification Enhancement Proposal created on 2025-07-08 that set up MCP's governance. Those rules are a historical record and do not reflect later changes.

**Starting out.** Priya files an issue and then submits a pull request. She asks nobody for permission first, since SEP-932 counts anyone who files issues, submits pull requests or takes part in discussions as a Contributor, with no formal membership or approval. This places her on the first of four levels: Contributors → Maintainers → Core Maintainers → Lead Maintainers. The proposal picked that hierarchy because it matched how decisions were effectively made at the time, and it expected governance to continue evolving.

**Working with the component's owners.** The SDK is the responsibility of its Maintainers. They have write/admin access to their repositories and may establish processes specific to their component, so Priya checks whether this SDK has any.

**Taking on the Maintainer role.** Suppose Priya later becomes a Maintainer. That happens by appointment from the Core Maintainers.

**Changing jobs.** A while later she joins another company. Membership under SEP-932 is tied to individuals rather than companies, so the role was hers and not her former employer's. The rule exists to maintain continuity in exactly this case, and also to keep any single organization from capturing the project and to put protocol integrity above corporate interests.